Activities in the Compliance API Activity Feed don't all carry the same actor fields. An IP address (`actor.ip_address`) and a user agent (`actor.user_agent`) are absent for certain actors, such as `scim_directory_sync_actor` and `anthropic_actor`. A user ID (`actor.user_id`) and an email (`actor.email_address`) are present for a `user_actor`. Code that reads any of these four fields should first check the discriminator that names the kind of actor, which is `actor.type`.